Priya builds a small scheduling app on her own, with no employer and no team. She heard that Anthropic was holding a gathering in San Francisco meant for solo builders like her, and she wanted to know what it was and whether it fit her.

The event was Code with Claude: Extended San Francisco, dated May 7, 2026, in San Francisco, CA. Anthropic held it just for independent developers and early-stage founders, so a one-person builder like Priya was squarely in its audience. The program had three kinds of content: founder stories, builder deep-dives, and laptops-open workshops from Anthropic's Applied AI team.